**Q: Which plans and platforms get Claude for PowerPoint?**

Anthropic's changelog lists four plans on which Claude for PowerPoint is generally available: Pro, Max, Team, and Enterprise. It names three platforms: the web, Windows, and Mac. One condition applies across them, which is that you need a supported version of PowerPoint. A Pro subscriber on a Mac and an Enterprise user working on the web are therefore both covered, provided that each one runs a supported PowerPoint version. Anthropic gave these availability details in the entry announcing that Claude for PowerPoint builds slides in parallel.